**Early vulnerability fixes and CI scanners with Claude Code**

A team that already runs static analysis and dependency scanners in CI has coverage for supply-chain checks, policy enforcement and language-specific rules, but those results arrive late. Finding common vulnerabilities sooner, as Claude writes the code and before the session ends, is the job of Claude Code's security-guidance plugin. The team should keep its CI scanners, because the plugin is one layer of defense in depth, can miss issues, and leaves those CI tasks alone.